**Q: How can I tell, from a Claude Code status line script, how much of my cache writing came from misses?**

Compare two fields in the `prompt_cache` object (Claude Code v2.1.251 or later). `cache_write_tokens` is every token written to the cache this session, and `miss_recache_tokens` is the tokens written by requests counted as misses, meaning requests that re-processed content the cache already held. For scale, `requests` gives the number of API requests recorded for the main conversation this session; subagent requests are excluded.

```bash
jq -r '.prompt_cache.miss_recache_tokens // empty'
```